An administrator can hide a Claude Code plugin from the marketplace and prevent its installation at every scope by giving it `false` in managed settings. The opposite policy is just as firm: when managed settings enable a plugin, a developer's `false` in `.claude/settings.local.json` doesn't turn it off, since managed settings win over local ones. Both policies are expressed through entries in `enabledPlugins`, keyed by `plugin-name@marketplace-name`.